Every email that the `label_urgent_customer_support` action flags ends up with both an `URGENT` label and a star. This TypeScript example from the email-agent demo in `anthropics/claude-agent-sdk-demos` handles the flagged emails one at a time, awaiting each call, with labeling before starring. The handler, which runs when the user clicks the action in chat, applies the label through `await context.addLabel(email.message_id, "URGENT")` and adds the star through `await context.starEmail(email.message_id)`.